A build engineer asked where he could enter the number of tests that passed so the verdict would reflect it. In the Code Modernization plugin, there is no such place.

In step 5 of `/code-modernization:modernize-verify`, Claude writes `analysis/$system/equivalence/test-runs.json` once, with paths and words only. Its keys are `date`, `legacy` (`ran`, `how`, `why`), `leftOut`, `suites` and `canaries`. A canary is a test run on a scratch copy with one line deliberately broken:

```json
"canaries": [ { "module": "<module>", "change": "<what you broke>",
               "junit": ["analysis/$system/equivalence/canary/<module>"], "log": [] } ]
```

Every suite and canary needs `junit` or `log`, because a file the proof pack cannot parse is no evidence. `module` is the folder name under `modernized/$system/`, though an uplift's suites and canaries may name a unit. A suite's `note` puts the cause first, in under 250 characters.